Approving a draft reply does not by itself release any money in the refund walkthrough from Anthropic's Small Business plugin. After the owner accepts the draft, a second prompt asks about the refund alone. It states the amount, the customer's name and email address and the transaction ID, and it closes with "Reply Y to proceed." Only once the owner replies Y is the refund issued through PayPal. These two approvals appear in the refund-request example of the ticket-deflector skill.